`warn-env-file-edits` is the example rule that the writing-hookify-rules skill, part of Anthropic's hookify plugin, uses to show multiple conditions on a file event. It fires when `file_path` regex-matches `\.env$` and `new_text` contains `API_KEY`, and its message reminds Claude that the file should be in .gitignore. A second example in the skill pairs `file_path` matching `\.tsx?$` with `new_text` matching `console\.log\(` to catch console.log in TypeScript files.

```markdown
---
name: warn-env-file-edits
enabled: true
event: file
conditions:
  - field: file_path
    operator: regex_match
    pattern: \.env$
  - field: new_text
    operator: contains
    pattern: API_KEY
---

You're adding an API key to a .env file. Ensure this file is in .gitignore!
```